The Gleap plugin for Claude is made up of three parts. One is a connector, also named Gleap, which connects to mcp.gleap.ai. The other two are skills: `draft-support-reply`, which drafts a reply to a Gleap support ticket, and `triage-inbox`, which triages the Gleap support inbox. All three appear under "What's included" on the plugin's Claude marketplace listing.